The Claude Enterprise Analytics API and the Claude Code Analytics API have similar names but take different keys. The Claude Enterprise Analytics API uses an Analytics API key, and it is where a Claude Enterprise organization finds the Claude Code activity of its claude.ai users. The Claude Code Analytics API is part of the Admin API and requires Admin API credentials, such as a Console Admin API key.